An engineering director dreads assembling his group's weekly note, because the news is scattered across chat channels, shared documents, inboxes and meetings. He wants to know where Claude would be told to look.

In Anthropic's anthropics/skills repository, the internal-comms skill's guide to 3P updates ("Progress, Plans, Problems") tells Claude to pull from available sources whenever possible, and it names four. In Slack, Claude looks for posts from team members with their updates, ideally in large channels with lots of reactions. In Google Drive, it looks for docs written by critical team members that have lots of views. In email, it looks for messages with many responses or a lot of relevant content. On the calendar, it looks for important non-recurring meetings, such as product reviews. These are the places the director's scattered news would come from, provided Claude has access to them.